# Design note: why Cowork on Windows is tied to administrator rights

Cowork in Claude Desktop for Windows uses a virtual machine, and a background service shipped with the app runs that machine. Windows registers the service only when Claude is installed with administrator privileges. This rule explains how each install path behaves.

**The individual installer can fall back.** A full-featured install, Cowork included, needs admin rights and raises a Windows UAC prompt. If that prompt is declined, or the elevated install fails, Claude Setup (`ClaudeSetup.exe`) displays "Administrator access is required to install Claude with full features" and exits. People unable to get approval are given another choice: install Claude without Cowork. They get the desktop app, and Cowork on desktop stays unavailable.

**The MSIX cannot fall back.** The package registers whole, with its Cowork service, or not at all. Deploy it per user, as an Intune line-of-business app assigned to users or with an unelevated `Add-AppxPackage`, and Windows rejects it with error 0x80073D28. Two routes get past the error: Claude Setup run with administrator approval on that device, or machine-wide provisioning in system context through `Add-AppxProvisionedPackage`.

**Privileges do not overcome an unsuitable host.** Virtual machines and VDI environments without nested virtualization are unsupported, so Cowork will not run there however Claude was installed. When it is unclear whether the host is the obstacle, Claude Desktop records its checks in `supported-features-info.json`, reached through Help > Troubleshooting > Show Logs, and that file identifies the check that is failing.